At a university on Slack Enterprise Grid, an administrator named Hyun-woo can't get Claude to reach a Google Cloud project from a research channel. The channel has no guests, appears in just one workspace, and has the right setup attached directly to it.

The cause is how the channel was made. A channel created at the Enterprise Grid organization level counts as shared across workspaces, even if it appears in only one. His **How should Claude work in channels with guests** setting is **Channel only**.

In a channel shared across workspaces in an Enterprise Grid but not with another company, Claude Tag can't use federated connections, such as this Google Cloud identity, under **Channel only**. That holds with or without a guest, and even when the bundle holding the connection is attached directly to the channel. Reattaching won't help; Hyun-woo needs a channel that isn't shared across workspaces.